**Q: My MCP server gets its token from a `headersHelper` command. I expected Claude Code to switch to an OAuth login when the token is bad, but the connection just failed. Is that a bug?**

It's intended. When a server's `headersHelper` command supplies the `Authorization` header, Claude Code doesn't fall back to OAuth for that server. If the server answers the connection with HTTP 401 or 403, Claude Code marks the connection as failed and reports:

```text
Server rejected the Authorization header minted by the configured headersHelper (HTTP 401). Check that the helper command returns a valid credential for this MCP endpoint — OAuth fallback is disabled when the helper supplies Authorization.
```

What needs fixing is the credential the helper prints, which the server's endpoint has to accept.